An application security reviewer, Kwame, is assessing his company's in-house assistant, which acts as a Model Context Protocol (MCP) host. The team wants users to attach files for tools, and Kwame asks what checks the host should run on that content and who is defining them.

Two groups share the question. The MCP File Uploads Working Group coordinates with the Security Interest Group on host-side validation requirements for user-supplied file content. For general upload hygiene, the draft proposal SEP-2356 references OWASP ASVS V5, found at https://owasp.org/projects/asvs. Kwame can therefore consult OWASP ASVS V5 for general upload practice while he follows the MCP-specific host requirements through the working group. Because SEP-2356 is listed as Draft, it is a proposal and not an accepted part of the MCP specification.